The loop behind a warehouse inventory assistant uploads the whole conversation on every request. Its developer wants to give Claude a token allowance for each stock reconciliation, but he worries that repeated uploads will burn through it, and he considers trimming old messages to compensate.

Resending history does not drain a task budget. This Claude API beta feature (header `task-budgets-2026-03-13`, supported on models such as `claude-sonnet-5-5`) gives Claude a token countdown for one agentic turn, meaning everything it does in response to one user message that carries no tool results. The countdown drops only for new material: tokens Claude generates and content it has not seen before. Messages from earlier requests in that turn are counted once, however often they are resent.

He can set `task_budget` in `output_config` and keep sending the full history. The payload grows, while the budget falls only by each request's additions.